Something looks off in the logs of a supply-ordering agent for restaurant kitchens. It runs on `claude-opus-5-6` with a 100,000-token allowance, the client's tally of everything sent and received has passed that number, and the agent is still comparing vendor prices. The client resends the whole conversation with each new tool result.

The mismatch comes from what a task budget counts. In this beta feature (header `task-budgets-2026-03-13`), the countdown reflects tokens Claude has processed in the current agentic loop, not tokens the client resends between requests. The payload keeps growing with repeated history, while the budget decrements only for what is new: tokens Claude generates and content it has not seen before. A client that sends full history on every follow-up request might therefore arrive at a different count from the one Claude tracks. The developer can leave `task_budget` alone and let the model self-regulate.